`npx promptfoo@latest init` is a command that users of the claude-cookbooks summarization evaluation can skip. Anthropic's evaluation README for the summarization guide notes that the step is not needed for this example, because an initialized `promptfooconfig.yaml` file is already present in the `evaluation` directory. That existing file is the configuration passed to Promptfoo, through the `-c` flag, when the evaluation is run.